**How to correct one paragraph in a web text editor with browser use**

Suppose a draft in an online editor has a paragraph with a wrong figure. With the browser use tool (`browser_toolset_20260801`, Messages API, on a supported model such as `claude-opus-5-5`), the edit takes a few member calls, each executed by your application in its own browser.

1. **Look at the draft.** `screenshot` returns an `image` block of the viewport. If the figure is too small to read, `zoom` crops and upscales a `region` given as `[x0, y0, x1, y1]` in viewport pixels:

```json
{ "region": [200, 320, 760, 420] }
```

2. **Select the text.** `triple_click` clicks the left button three times on a coordinate or referenced element, which typically selects a line or paragraph. It is one of five click members, alongside `left_click`, `right_click`, `middle_click`, and `double_click`. Any of them can carry `modifiers`, a chord such as `"shift"` or `"ctrl+shift"` held during the click.

3. **Enter the replacement.** `type` enters its `text` literally at the current focus. For a form element beside the editor, such as a "Featured" checkbox or a category select, `form_input` sets the referenced element's `value` directly: a `boolean` for the checkbox, and an option's value or visible text for the select. Values may be a `string`, `number`, or `boolean`.

4. **Remove stray characters.** `key` accepts a single key (`"Enter"`), a chord (`"ctrl+a"`), or a space-separated sequence (`"Backspace Backspace"`). Its `repeat` input runs from 1 to 100 and defaults to 1:

```json
{ "text": "Backspace", "repeat": 6 }
```

When a key must stay down, `hold_key` takes `text` and a `duration` of 0 to 30 seconds. Your executor checks these ranges, because the API doesn't.